Deshawn, a backend engineer at a logistics firm, keeps getting an error saying the model he asked for doesn't exist. He has checked the model ID character by character and it is spelled correctly. His team runs everything in us-east-1.

The likely cause is the region. Amazon Bedrock does not host every model in every AWS region, and asking for a model ID in a region that lacks it produces exactly this cryptic message. As an illustration, suppose Claude Sonnet is available in us-west-2: a request for it sent from us-east-1 fails even though the ID is valid.

Deshawn should look at the `region_name` passed to his Python boto3 client. He can also replace the plain model ID with an inference profile ID, which makes AWS route the request to a region that hosts the model. Those IDs are listed under "Cross-region inference" in the Bedrock console.